Homeowners using a solar-panel sizing tool upload a year of electricity bills, then wait while Claude works out a system size. To cover the silence, the developer cycles through canned phrases such as "Crunching numbers…", which have nothing to do with what Claude is doing at that moment.

Thinking titles, a beta feature of the Claude Messages API, replace that guesswork. A thinking title is a short status line that says what Claude is working on. Titles stream while Claude thinks, so the interface can show progress through long reasoning, before answer text appears. They work on Claude 4 and later models.

To get them, stream the request, send the beta header `thinking-display-titles-2026-12-01`, and set:

```python
thinking={"type": "adaptive", "display": "titles"}
```

One canned phrase is still worth keeping as a placeholder, because a thinking block can produce several titles or none.